**Renames, moves and replacements: three kinds of response change in `2026-10-21`**

Claude API version `2026-10-21` stops returning the old names of renamed fields in the Admin API and the Claude Enterprise Analytics API. The changes demand different amounts of work, so it helps to sort them.

*Plain renames* need only a new key. Role-based access control (RBAC) objects supply three. A group lists `role_ids` in place of `roles` when created, listed, retrieved or updated. A role, listed or retrieved, carries `display_name` where `name` used to be. A group member has `rbac_group_id` in place of `group_id` when members are listed or added, and in the response to removing one. The Analytics API adds two more: activity summaries come back under `data` (formerly `summaries`), and the per-user usage and cost reports identify a person by `actor.email_address` (formerly `actor.email`).

*A move* changes the depth of the value. Organization and workspace rate limits drop the top-level `group_type`, and the value is read at `group.type`. This holds for listing and for the response to setting a workspace's rate limits:

```python
kind = limit["group_type"]      # 2023-06-01
kind = limit["group"]["type"]   # 2026-10-21
```

*A replacement* changes the values as well. API keys lose `workspace_id` in list, retrieve and update responses, and `scope` takes over with different values, so the logic that reads it has to be rethought.

Two old names survive on the request side. `group_type` remains the query parameter of the rate-limit list endpoints, and `workspace_id` remains the filter for listing API keys. A global find-and-replace would break both.